Four scopes go together on certain parent-level Claude Admin API keys created under Centralized Management: `read:rbac_groups`, `read:compliance_org_data`, `read:compliance_user_data`, and `read:compliance_activities`. Reading invites, custom roles, or members takes an additional step, namely a key with `read:members` created separately in every organization. You choose this combination when the new key, which works across all organizations under the parent, takes over from an older key that had the `read:org_audit` scope.